Switching models won't clear the 400 error that a Claude Messages API request gets for sending `temperature`, `top_p` or `top_k` on a current enough API version. The rule is tied to the version: from API version `2026-10-21` onward, every model returns the error when any of those parameters is present. The fix is to remove all three from the request and describe the desired behavior in the prompt.